An OAuth token endpoint is not always part of the short-lived token flow on a self-hosted Claude Managed Agents server. If your model gateway accepts what your HTTP callback returns, the server can send that result to the gateway as it is. You get this behavior by omitting the whole `inference.credentials.exchange.*` group. The callback, which returns a signed assertion, can't be omitted: its address goes in the required `inference.credentials.assertion.url`. All of these settings apply only with `inference.credentials.supplier: oauth_exchange`.